After several hours of work, Amara's research agent has piled up old messages and bulky tool output, and it is running out of room. Colleagues have given her three conflicting tips: save notes outside the conversation, shrink the history, or throw away old tool results. She cannot tell which one suits her case, or whether she has to pick only one.

These tips correspond to memory, compaction, and tool clearing, three context engineering strategies, that is, ways of managing what a long-running agent keeps in its context. The Claude Cookbook compares them in "Context engineering: memory, compaction, and tool clearing", a March 2026 recipe at platform.claude.com/cookbook. It explains when each strategy applies, what it costs, and how the strategies compose. That last topic answers Amara's question about using more than one in the same agent.